**Timeline: what runs when in a Claude Managed Agents webhook service**

The service described here starts an agent whenever a repository webhook arrives.

**Before launch.** The team defines the agent (the persisted, versioned configuration) and the environment (the container template). These are control-plane resources, managed with the `ant` CLI. The agent has to exist at this point, because a session can only be started by pointing at an agent's ID. That ID is saved to an environment variable; config or a database would serve equally well.

**On each webhook.** Sessions are the dynamic data plane, so the application creates them through the SDK. The per-invocation call has the form `sessions.create(agent={type:..., id: ID})`. In the Python SDK's beta namespace, passing the stored ID directly and adding a spend cap:

```python
session = client.beta.sessions.create(
    agent=AGENT_ID,
    environment_id=ENVIRONMENT_ID,
    budget={
        "type": "limit",
        "max_list_cost": {"amount": "500", "currency": "USD"},
    },
)
```

The amount is in cents, so `"500"` means $5.

**During the session.** The platform enforces that budget as a hard, dollar-denominated cap on this one session. The check happens before each model request and the request that crosses the cap completes, so the total can end slightly above it. The Messages API's `task_budget` is a different mechanism: it is counted in tokens, it is advisory, and the model uses it to pace itself within one agentic loop.

**Never on this path.** `agents.create()` does not belong in the webhook handler. Placed there, it would add create latency to every delivery and pile up orphaned agent objects. If it turns up in a handler, hoist it into one-time setup and persist the ID.